**What Manual mode requests carry to the LLM gateway**

A **Manual** mode request from the Claude tab of Claude Desktop 19.28495.1 or later carries the same parts as an Auto mode request when the session asks for the model provider's safety review. This is true of every request of such a session. As a result, the organization's LLM gateway receives the same details of the session that it would receive in Auto mode. Turning off **Server-side Auto mode checks** stops these review requests.